A hobbyist programmer sends Claude a sketch of a shape and expects a calculation. His request contains the picture and nothing else, and nothing in the sketch says what he wants.

Such a request is allowed: a user message to Claude can contain only an image block with no text prompt. The Claude Cookbook vision best-practices notebook (May 8, 2024, Anthropic Python SDK, model set to `claude-opus-5-5`) shows what came of it. A drawing of a circle that held no question was sent alone, and Claude simply described it as a black circle outline on a white background with a horizontal line segment inside.

He has two ways to ask for more. He can write the question on the image, or he can add a text block after the image block in the `content` list:

```python
{"type": "text", "text": "What is the area of this circle?"}
```